**When do the plugin settings actually kick in? Terminal versus CI, admin policy versus repo file.**

Two Claude Code keys are involved: `extraKnownMarketplaces` registers a plugin marketplace, and `enabledPlugins` names the plugins to enable.

From managed settings, the organization-wide policy, both keys apply at session start. That holds for interactive terminal sessions on every machine that receives the settings. It also holds for `-p` and CI runs, with the difference that installs there run in the background.

From a repository's `.claude/settings.json`, the two keys diverge. `enabledPlugins` is applied in both session types, at session start in an interactive terminal. `extraKnownMarketplaces` requires a trusted folder: interactive sessions apply it after the contributor accepts trust, and `-p` or CI runs apply it in trusted folders only.